**What does a .NET project need before it can use Claude message threads?**

Three things have to be in place for .NET code to use the helper for message threads, the beta feature that lets the Claude Messages API hold recent conversation state. The `Anthropic` package must be 13.2.0 or newer. The `Anthropic.Helpers.Beta` namespace must be available, since the helper's factory is an extension method defined there. Finally, the creation parameters need a value for `Messages`, and an empty collection works. The factory is `client.Beta.Messages.Thread(new ThreadCreateParams { ..., Messages = [] })`, and the object it returns sends turns through `await thread.Send(...)`.